"Web: Performance and CPU (Meeting SDK)" is a reference document inside the Zoom plugin, a Claude plugin for planning, building and debugging Zoom integrations that lives at `partner-built/zoom-plugin` in Anthropic's knowledge-work-plugins repository on GitHub. Its file path within the plugin is `skills/meeting-sdk/web/references/web-performance-cpu.md`. The document's opening claim is that the common questions about running the Zoom Meeting SDK on the web "boil down to resource usage and rendering constraints."